Starting the model's reply for it, for instance by placing an opening brace in a final assistant message to steer toward JSON, makes a Claude Haiku 5.5 request fail with an error. The last entry in `messages` must be a user turn for this model. Code ported from Claude Haiku 4.5 should be checked for the pattern, which is known as assistant message prefill.